An async podcast-transcript summarizer reads the underlying HTTP response from Claude calls so that it can log the body for debugging. After upgrading to the `anthropic` Python SDK 1.x, those logging lines break.

The code uses `.with_raw_response`, the accessor that returns the raw response object, and 1.x changed how that object is read. On async results, `parse()`, `json()`, `text()` and `read()` each need `await`. On raw responses everywhere, sync or async, the `.text` property becomes the `.text()` method and `.content` becomes `.read()`. With `raw` as an async raw response:

```python
# 0.x
body = raw.text
data = raw.content
message = raw.parse()
# 1.x
body = await raw.text()
data = await raw.read()
message = await raw.parse()
```

Type annotations that name `LegacyAPIResponse` also have to be replaced. Running `pyright` or `mypy` with 1.x installed flags nearly every missed call site.